**Q: Exactly which `type` fields in the Claude Tag API are open-ended? I'm writing validation rules and need the list.**

There are six, and any of them might gain a value at any time. They are the `type` of:

* a guest policy
* a reply mode
* a setting's source
* a Bundle target (the `btgt_` resource that attaching a Bundle returns)
* a credential's authentication
* a domain entry's action

For each one, have your validation accept a value it doesn't recognize as a plain string instead of rejecting the response. An error's `error.details.error_code` can grow in the same way, and an unknown code is handled by its HTTP status. These rules apply to the Claude Tag API beta, which manages Claude Tag in Slack and is open only to Claude Enterprise organizations.